Security boundaries at Anthropic, as described in its article "Building effective human-agent teams," are clearly defined limits that apply to entire Slack workspaces, meeting transcripts and doc libraries. They replace deciding agent access one doc or one Slack channel at a time. Within a boundary, context flows to every teammate, human or AI. Anthropic says a small number of clear, workspace-level boundaries increases what agents and humans can access, reduces confusion about what can be shared with whom, and removes decision fatigue from day-to-day work.